Kenji, a compiler engineer with a verified Claude Ultra account, never meets a five-hour session limit, but a heavy week in Claude Code has used up his general weekly limit by Friday morning. He wants to know how to keep working.

An Ultra subscriber at a usage limit has three options:

- Enable usage credits to continue on the Ultra plan after reaching the general weekly limit or the separate weekly limit for Fable.
- Switch to a Claude Console account and buy API usage credits, which suits intensive coding sprints and is billed at standard API rates.
- Wait for the limits to reset.

Kenji turns on usage credits to finish Friday's work. He can't pay for it with the monthly API credits that come with Ultra, because those don't work in Claude Code or the Claude apps, including for usage credits.